**Google managed versus Anthropic managed, and Foundry too**

*One of our teams uses Claude on Google Cloud and another uses Microsoft Foundry. I heard that JSON-schema responses only work on the Anthropic managed flavor of Google Cloud. Can both teams use them?*

Both can, and what you heard is mistaken. Structured outputs, which make Claude's response follow a JSON schema that you send with the request, are stable on both variants of Claude Models on Google Cloud: Anthropic managed and Google managed. They are also stable on Microsoft Foundry. Your Google Cloud team can extract fields from text such as invoices on either variant, and your Foundry team has the feature as well.